# Moving a Python Service From Server-Side to Client-Side Claude Fallback

Server-side fallback lets the Claude API retry a refused request on another model. Client-side fallback does the retrying in your process, through the Anthropic SDK's refusal fallback middleware. The list of entries (one per fallback model) looks portable, but for fast mode requests the `speed` key needs a rewrite. Sort your existing entries into three groups.

**Entries with `"standard"`.** Replace the value with `null`, which is `None` in Python. The middleware calls for `null` rather than `"standard"`, and the null takes `speed` off the retry.

**Entries with no `speed`.** These change behavior silently. If the fallback model lacks fast mode, the server-side method simply ran the attempt at standard speed. The middleware retries at `"fast"` and receives a 400 error. Add the null here too.

**Entries with `"fast"`.** They mean fast only before and after the move. On the server side you may have seen two consequences: a 400 error for the entire request when the model had no fast mode, and the previous refusal coming back when your fast mode limit on that model was 0 or used up.

The finished client looks like this:

```python
from anthropic import Anthropic, BetaRefusalFallbackMiddleware

client = Anthropic(
    middleware=[
        BetaRefusalFallbackMiddleware([{"model": "claude-opus-4-8", "speed": None}]),
    ],
)

response = client.beta.messages.create(
    model="claude-opus-5-5",
    max_tokens=1024,
    speed="fast",
    messages=[{"role": "user", "content": "Explain how a race condition happens."}],
)
print("Served by", response.model)
```

Claude Opus 5.5 gets the fast request. If it refuses, Claude Opus 4.8 receives the retry at standard speed, and `response.model` tells you which of the two answered.